**Where the flagged-request prompt is limited in Claude Code**

On a phone, a Claude Code cloud session in the mobile app won't let you edit a flagged prompt and retry it. Your ways forward are changing models or picking the session up in the desktop app or a desktop browser. A non-interactive run has a different outcome: the turn stops with a refusal when a safety classifier flags the request, and SDK integrations unable to display the prompt behave the same way. Both cases apply when **Switch models when a message is flagged** is set to **Ask each time**.